`sandbox.credentials.preset` set to `"none"` allows sandboxed commands in Claude Code to read all saved logins, while `sandbox.filesystem.allowRead` allows a single one. These matter since Claude Code 2.1.341, which stopped sandboxed commands from reading saved SSH, cloud and similar logins by default. In Claude Desktop the hiding was paused, except with telemetry off, or on third-party providers where Claude Code's own settings turn on the sandbox. Desktop admins keep access by putting the `"none"` preset in managed settings; without `parentSettingsBehavior: "merge"`, any setting there turns the sandbox off.